Text injected into an agent's inputs could try to construct a link that carries private data to an outside site. Claude Managed Agents (beta) makes that less likely by letting the agent fetch only addresses the session has already seen. New addresses can nevertheless arrive through custom tool results, retrieved pages, search results and relayed end-user text. For that reason the site allowlist on `web_fetch`, named `allowed_domains`, should remain in place. Developers who know URL validation from the Messages API will find a comparable rule here, with a different set of accepted sources.